Security and governance is a skill domain in the CockroachDB plugin for Claude Code. The plugin's marketplace listing names five topics for it: audit logging, TLS certificates, SSO/SCIM, CMEK encryption and compliance documentation. It is one of the 9 operational domains across which the plugin's 22+ structured skills for working with CockroachDB clusters are organized.